**My Claude API agent calls a booking tool, and the app fails whenever the tool receives invalid input. What should I turn on?**

Use strict tool use. Setting `strict: true` on the tool guarantees schema validation on tool names and inputs, which is the right fix when invalid tool inputs are what breaks your application.

Strict tool use is one of the two structured outputs features on Claude Platform, and it is easy to confuse with the other one. JSON outputs, set through `output_config.format`, only determine the format of Claude's response; that response schema does not apply to tool calls. Adding a response schema therefore would not address your booking tool's inputs. If you also want the reply as schema-following JSON, the two features can share a request.